`400 invalid_request_error` is the response that a zero-data-retention (ZDR) organization receives from Claude Fable 5.2, Claude Fable 5.1 and Claude Fable 5. Claude Fable 5.2 and Claude Fable 5.1 are Covered Models, with 30-day retention required. For Claude Fable 5.1 there is a narrow exception: ZDR is permitted when Anthropic has expressly authorized it.